Product descriptions from a candidate replacement model read well to the owner of an online furniture store, yet her Claude API test suite ranks the current model first. The suite's expected answers are descriptions the current model wrote last year, and scoring measures how closely new text matches them.

That setup is reference-match scoring against model-generated gold. When the expected outputs are a model's outputs, the score rewards imitating that model, not being right. A model migration is the worst case: gold derived from the incumbent makes the incumbent look best by construction, and the successor is penalized for every stylistic difference.

Her ranking therefore says little about which model writes better descriptions. The eval should use a rubric or a pairwise judge rather than reference similarity, and the incumbent's outputs must not serve as gold in a comparison that includes the incumbent.